Even a rough comparison with other projects is better than ignoring impact altogether, so scientists should judge their work relatively rather than on an absolute scale. They should also push actively against the default outcome, which is irrelevance for a discovery and non-use for a technology. Both pieces of advice are key principles in Optimization Function Selection, a skill for defining research success within the bio-research plugin of Anthropic's knowledge-work-plugins repository.